**How to Get First Reports from Windsor.ai for Search Ads**

These steps take a new user of the Windsor.ai for Search Ads plugin for Claude from installation to two account-wide reports.

**1. Add the plugin.** Use the "Add to Claude" option on its Claude marketplace page. The plugin comes with a connector called Windsor Search Ads, and that connector's address is `mcp.windsor.ai`.

**2. Sign in and link ad accounts.** Setup belongs to the `search-ads-get-started` skill, whose purpose is to bring a user to a first answer. It covers signing in to the Windsor.ai search ads MCP (Model Context Protocol) server and connecting accounts from Google Ads, Microsoft Ads (Bing Ads) or Yahoo! JAPAN Ads. The same skill handles reconnecting an account later.

**3. Review campaign performance.** Run:

```
/campaign-report
```

The result is a campaign performance report that takes in every connected account on Google Ads, Microsoft Ads (Bing Ads) and Yahoo! JAPAN Ads. Because it draws on connected accounts, link each account that should appear during step 2.

**4. Check spending against budget.** Run:

```
/pacing
```

Pacing means how spending so far compares with the budget. This command reports month-to-date ad spend against budget for each connected account, client or brand, and it identifies the ones projected to over-spend or under-spend.

The two commands answer separate questions. `/campaign-report` shows how campaigns are performing, while `/pacing` shows whether this month's spending is on course for its budget.